Rosalind manages desktops for an architecture firm whose staff all have Google Workspace accounts. She pushed a configuration so that people could log in with those accounts, but on her test laptop the app opened with no login screen at all.

Her deployment is Claude Desktop on 3P with Google Cloud's Agent Platform (formerly Vertex AI), and the feature she wants is in-app Google sign-in, where users sign in with their Google account inside the app. It depends on a pair of keys: `inferenceVertexOAuthClientId` and `inferenceVertexOAuthClientSecret`. Rosalind had delivered the client ID and forgotten the secret. With only one of the two set, Claude Desktop shows no **Sign in with Google Cloud** page, whichever key is missing. The two belong in the configuration together. When both are present, the app shows the **Sign in with Google Cloud** page at first launch.